**I'm writing the cleanup step for refused Claude API calls, streaming and non-streaming. What do I save from `content`, and does timing matter?**

Save nothing. Timing changes only what `content` looks like:

- **Refused before any output:** `content` is empty, so there is nothing to keep.
- **Refused partway through:** `content` holds the blocks produced before the refusal. They are incomplete, so discard them.

In both cases the refused request counts against your rate limits.

A refusal on the Claude API is a 200 response with `stop_reason: "refusal"`. When you stream, `stop_reason` and `stop_details` arrive in the `delta` of the `message_delta` event. Have your cleanup step read that event and drop whatever blocks it has accumulated when the value is `refusal`.